**Q: What does a comment from the Code Review Plugin look like on a pull request?**

A review posted by Anthropic's Code Review Plugin with `/code-review --comment` opens with a "Code review" heading and states how many issues were found. The issues follow in a numbered list. Each gives its reason, such as the rule it breaks in a CLAUDE.md guideline file or the cause of the bug, plus a GitHub link to the code with the full commit SHA and a line range. The plugin's README example begins like this, with the SHA shortened for display:

```markdown
## Code review

Found 3 issues:

1. Missing error handling for OAuth callback (CLAUDE.md says "Always handle OAuth errors")

https://github.com/owner/repo/blob/abc123.../src/auth.ts#L67-L72
```